Caller identity is what a refusal's credit token is tied to on Amazon Bedrock (bedrock-runtime included) and on Claude Models on Google Cloud (Google managed), since neither has workspaces. That token is the value a retry sends to another Claude model to get cache read pricing. The feature behind it also runs on the Claude API, Microsoft Foundry, Claude Platform on AWS and the Anthropic managed version of Claude Models on Google Cloud. In all of these places it is a beta named fallback credit, enabled by `fallback-credit-2026-07-01`.